# Timeline of a ledger export with the TRES Finance tres-report-create skill

This sequence follows a request for an ERP Pre-Sync spreadsheet through tres-report-create, the report generation skill in the TRES Finance plugin for Claude Code.

**Step 0, scope.** Report type, date range and currency are clarified first.

**Step 1, trigger.** Claude looks up the `exportFormat`, the UPPER_CASE catalog code. ERP Pre-Sync is PRE_SYNC_JOURNAL, one of ten LEDGER reports. Its counterpart ERP Post-Sync is POST_SYNC_JOURNAL. The rest are BASIC_RAW_TRANSACTIONS for Transaction Ledger, EXTENDED_RAW_TRANSACTIONS for Realized Gains & Losses, COST_BREAKDOWN_RAW_TRANSACTIONS for Cost Breakdown Raw Transactions, RECONCILIATION for Ledger Reconciliation, COST_BASIS_ROLL_FORWARD for Cost Basis Roll Forward, ASSET_ROLL_FORWARD for Asset Roll Forward, MT940 for MT940 Statement, and ROLLUP_BREAKDOWN for Rollup Breakdown, which needs extra parameters.

Three more parameters always accompany the code: a descriptive, unique `exportName`, a `currency` of `"usd"` unless the user chose another, and an `outputFormat`. A spreadsheet request means `"XLSX"`, while `"CSV"` suits downstream analysis. All of them travel as GraphQL variables with exactly those names, because the BFF, the TRES service receiving the query, reads `info.variable_values` by name. An inline literal or a renamed variable such as `$ef` yields no report and no warning. The query is sent with the MCP `execute` tool.

**Step 1b, schema lookup.** This step applies only when a report is missing from the skill's tables, so it is skipped here.

**Step 1c, verification.** Polling by the exact name confirms that a report row exists, catching silent failures.

**Step 2, waiting.** The report query is polled until status == DONE, with `exportName` identifying the report.

**Step 3, optional.** The file is downloaded and analyzed.